**`/diff` and `/security-review` in Claude Code**

`/diff` shows what changed, and `/security-review` checks the diff for security vulnerabilities. Both Claude Code commands belong to the stage just before you ship a change. `/security-review` has a different focus from `/code-review`: the former looks for security vulnerabilities, while the latter checks the current diff for correctness bugs.